**How much of a workbook Claude in Excel understands**

Claude in Excel, Anthropic's product for using Claude with Excel and also known as Claude for Excel, understands a user's entire workbook. That understanding runs from nested formulas, meaning formulas that contain other functions inside them, up to dependencies across multiple tabs, where cells on one tab rely on values held on other tabs. The scope is therefore the workbook as a whole, covering both the logic inside a single cell and the links between sheets.